**`maxBudgetUsd` (TypeScript Agent SDK)**

`maxBudgetUsd` is a numeric `query()` option in the TypeScript Agent SDK, `undefined` by default. The query stops once the client-side cost estimate reaches the given value in USD. It is not an exact ceiling: the estimate can go past the value, so choose a number that leaves headroom. Only the spend of the current call counts toward it, and totals restored from a resumed session are excluded.

```typescript
import { query } from "@anthropic-ai/claude-agent-sdk";

for await (const message of query({
  prompt: "Hello",
  options: { maxBudgetUsd: 2 },
})) {
  console.log(message);
}
```